The "Virtual Method Implementation Guide" is a reference file in the partner-built Zoom plugin, a Claude plugin for planning, building and debugging Zoom integrations that lives in Anthropic's knowledge-work-plugins GitHub repository. Within the plugin, its path is `skills/meeting-sdk/windows/references/interface-methods.md`. It covers the Zoom Meeting SDK on Windows and shows developers how to find the interface methods that the SDK requires and how to implement them correctly.